A developer adapting Anthropic's teacher skills for her school network is reading the markdown outline of the math teacher plan and wants to know how it turns into a structured document.

The math reference of the `k12-lesson-differentiation` skill (anthropics/k12-teacher-skills) spells out the mapping for the document with `id: teacher_plan`. The outline defines the content and order of that document's `sections`. Every `##` heading, such as `## Formative Check` or `## Next Steps`, becomes one entry, and the body under that heading becomes its blocks.

Two block types have assigned uses. `from_shared` blocks carry the standard, the misconceptions and the exit ticket. `labeled` blocks carry the bold fields of the outline, such as these:

```markdown
**Got it (exit ticket passes):** [connect to forward standard or upcoming lesson]
```

With that mapping she can match each heading to its place in `sections`.